The `international-expansion` skill in Anthropic's employment-legal plugin (claude-for-legal repository) drafts four questions for the CFO and tax counsel. First, at what headcount does entity setup become more cost-effective than an employer of record (EOR), counting EOR markup, setup costs and ongoing compliance burden? Second, for roles carrying permanent establishment (PE) risk, do they create a taxable permanent establishment, and does that change the entity timeline? Third, what transition risks face employees already on the EOR if the company converts to an entity later? Fourth, who is the preferred EOR provider, and has its local compliance track record been vetted?